**Duplicate credentials give a 409, so I figure listing two vaults that cover the same MCP server gets caught by that check too. Correct?**

The 409 rule in Claude Managed Agents (beta) applies within one vault, where `mcp_server_url` must be unique among active credentials. Overlap across vaults is settled at runtime: when several vaults in the session's `vault_ids` hold a matching credential, the first vault with a match supplies it. That makes the list order a priority order. In this Python call, a match in `primary_vault` wins over one in `fallback_vault`:

```python
session = client.beta.sessions.create(
    agent=agent.id,
    environment_id=environment.id,
    vault_ids=[primary_vault.id, fallback_vault.id],
)
```